**Who can create documents and slide decks in an Enterprise organization**

Opening a doc or a slide deck that a colleague has shared stays possible for a Claude Enterprise member even when their custom roles don't allow creating one. Creation is the part that custom roles control. To build slide decks with Claude Slides, a member on a custom role needs the Slides capability. To make docs with Claude Docs, the member needs the Docs capability. Because they are two toggles, an admin can grant a role one and leave the other off.